**I'm writing a parser for the effective spend limits response before I have access to test it. What does the body look like?**

The response from List Effective Spend Limits (`GET /v1/organizations/spend_limits/effective`, a Claude API endpoint for Claude Enterprise organizations) has two top-level fields: `data`, an array of SpendSummary objects, and `next_page`, a string or null.

Each SpendSummary is one row of the report and has nine fields:

- `actor`: the user or scoped Admin API key on the row
- `amount`: the effective limit, a string or null
- `auto_raise`: automatic raise details, or null
- `currency`: the billing currency code
- `period`: `"daily"`, `"weekly"` or `"monthly"`
- `period_to_date_spend`: spend so far in the current period
- `scope`: a scope object
- `source`: the scope the limit was inherited from
- `spend_limit_id`: a string